**How to make requests with the monday.com plugin in Claude Cowork**

The monday.com plugin for Claude Cowork is operated through natural language. Its marketplace listing gives one instruction for use: "Ask in plain language." According to that listing, the plugin brings a user's monday.com work into every Cowork conversation, where the user can manage tasks, surface project status, collaborate on docs with live data, and build forms. The listing supplies five requests to try, grouped here by goal.

**To check on status,** name the board and say what should be called out.

- "What's overdue on my sprint board - show a status breakdown and flag any blockers"
- "Summarize this week's activity on the Product board and flag anything that's stuck"

**To set up a tracker,** state what it is for and list its groups.

- "Create a project tracker for the product launch with groups for Planning, In Progress, Review, and Done"

**To manage a task,** put several steps into one sentence. The example covers the priority, the assignee and the move together.

- "Add a high-priority task to the tracker, assign it to me, and move it to In Progress"

**To build a form,** say who it is for and which fields it needs.

- "Build a request form for the design team - project name, deadline, and type of asset needed"

These samples illustrate status reporting, task management and form building. Collaborating on docs with live data is also among the capabilities that the listing claims, although none of the five samples shows it.